Roughly 10-15x more tokens: that is how much a multi-agent system uses compared with a single agent. A team should calculate the cost at its expected volume before it commits to a complex architecture, and where budget or tokens are tight, it should choose a single agent or a carefully designed parallel workflow. The estimate and the advice both appear in Anthropic's guide "Building Effective AI Agents," under the question of resource constraints.